**Q: Self-hosted sandbox plus skills from a GitHub repo: supported?**

No. In Claude Managed Agents (beta), repository skill discovery happens in cloud sandboxes. The feature works by mounting a repository on the session through a `github_repository` resource and scanning its root `.claude/skills` directory at session start. Self-hosted sandboxes don't support GitHub repository resources, so that mount, and the discovery that depends on it, isn't available there. If you want the agent to pick up skills automatically from a mounted GitHub repository, run the session in a cloud sandbox.